**Resetting Agent Battle in about 30 seconds**

When the cause of a failure in the Agent Battle Minecraft workshop is unclear, four things can be renewed in roughly 30 seconds: the world, the bot, the relay registration and the agent. The reset restarts the stack and deletes the agent cache file, and the participant starts their agent again afterwards.

```bash
./setup.sh --restart && rm -f .agent_cache.json
python3 my_agent.py
```

The `cwc-fix` command in anthropics/cwc-workshops calls the first line "the universal fix".